An IT generalist at a landscaping company wants a morning summary of what happened in the firm's Claude organization. He made a key on the Admin keys page in the Claude Console and pointed his script at chat data, which answered with a 403 `permission_error` naming `read:compliance_user_data`.

That key is a Console Admin API key (`sk-ant-admin01-...`), and a key created on that page cannot hold `read:compliance_user_data`. User-data endpoints of Claude's Compliance API, such as chats, files and projects, will keep refusing it.

Since his summary needs only activity events, the Activity Feed fits, and he can send the same key there:

```text
GET /v1/compliance/activities
```

This works only if the key was created while the Compliance API was enabled for the organization. For chat content, he would need a Compliance Access Key created in claude.ai with `read:compliance_user_data` selected.